A bicycle-repair marketplace began with direct calls to Claude Opus 5.5 and later rebuilt its quote writer as an agent in Managed Agents on the Claude API. The old code had a per-call switch that made text come out quicker, and the engineer cannot work out where that switch belongs now.

That switch is fast mode, and its location depends on the product. In Managed Agents, `speed: "fast"` goes on the agent's model object. In the Messages API it goes on the request itself, as the old Python SDK code did:

```python
client = anthropic.Anthropic()

response = client.messages.create(
    model="claude-opus-5-5",
    max_tokens=1024,
    speed="fast",
    messages=[{"role": "user", "content": "Draft a quote for a wheel rebuild"}],
)
```

Claude Opus 5.5 has fast mode available through both APIs on the Claude API. Microsoft Foundry is the exception for Messages API calls: there `speed` is left out, and requests go to a deployment of a model whose ID ends in `-fast`.